**A merge gate that stopped catching serious findings**

Gabriel wrote a pipeline step that blocks a merge when an automated review reports something serious. It scanned the report for the word "Important" and for certain emoji. One day the step began to pass everything, even reports that described real bugs.

The report comes from the `/code-review` command, run through the Claude Agent SDK for TypeScript. Version 0.3.347 changed its findings list, which no longer says Important or uses emoji. A finding is to be treated as important unless it is labeled Nit, Pre-existing or Ungraded.

Gabriel inverts his logic. The step now goes through each finding, sets aside those labeled Nit, Pre-existing or Ungraded, and blocks the merge if any remain. A finding that carries none of the three labels is the kind that counts as important.